Three months into running a car-rental FAQ bot on the Claude API, its developer is asked whether a longer system prompt made each answer more expensive. When she built the bot's eval with `/claude-api build-eval`, she picked only latency and output length as per-case metrics, so the report shows nothing about cost. She assumes the old runs are useless for the question.

They aren't. The eval's runner, the script that sends each test input through the app, records `model` and `usage` on every case no matter which side-channel metrics were picked. Side-channel metrics are the measurements logged beside output quality, and picking them decides only what is displayed. Because the model and usage data were already captured, a `cost_usd` column can be added later. The picked metrics live as `perf_fields` in `_state.json`, and those fields are what appear as columns.